**Why does the held-out split restrict what my results page displays?**

*In my Claude Platform eval hillclimb, an agent session proposes a change each round. It's just a report page, so surely it can show test cases in full?*

It can't, because the held-out set (the test split) has to stay held out for the whole hillclimb. The session that proposes changes must not see held-out content, and that same session builds the results page and opens it to check it. This limits what the page may contain. A second rule covers what does appear there: nothing the page shows about a test case may feed into the next change. Both rules apply to any results page you build beyond `report.html`.